A knowledge manager at an engineering consultancy hears that old documents get filtered out when the company's brand voice is being discovered. She asks whether those files are skipped from the very start, or only later.

Only later. In the discover-brand skill of Tribe AI's Brand Voice plugin for Claude Cowork, started with `/brand-voice:discover-brand`, hard recency cutoffs are age limits applied on top of the softer recency scoring, meant to prevent stale content from polluting discovery. They apply at the deep-fetch stage, Phase 3. All sources are still collected during broad discovery (Phase 1) and triage (Phase 2). What the cutoffs filter is which documents get fully retrieved and analyzed. An eighteen-month-old email template of hers would still be found and triaged; the cutoff then governs whether its contents are fetched in full.